# Schema memo: a local table that mirrors Skills API data

A team copies its Agent Skills (uploaded or Anthropic-managed folders that extend Claude) from the Claude API's Skills API into a database for an internal catalog. The sync job is about to stop sending the `skills-2025-10-02` beta header, and the table needs these changes.

**Label column.** `display_title` held at most 64 characters and was unique per workspace. Its successor `display_name` holds up to 255, so the column must be widened. The uniqueness constraint must go, because two Skills may share a label. When an uploader omits the label, it is derived from the `name` in `SKILL.md`.

**Newest-version column.** It held `latest_version`, an epoch-microsecond string like `"1759178010641129"`. It now holds `latest_version_id`, a value like `"skver_01AbCdEfGhIjKlMnOpQrStUv"`, and version URLs use the same kind of ID. Rows that contain beta-era IDs prefixed `skill_version_` still work as input. To refresh one row, `GET /v1/skills/{skill_id}/versions/latest` resolves the newest version directly.

**Source column.** `source` arrived as the string `"custom"` or `"anthropic"`. It is now an object such as `{"type": "custom"}`, so the job stores `source.type`. The example catalog value is `"anthropic_example"`.

**Directory column.** Version objects no longer carry `directory`. Nothing is lost by dropping it, since it always matched the Skill `name`.

**Sync state.** List responses shrink from `{ data, has_more, next_page }` to `{ data, next_page }`, with `limit` accepting 1 to 1,000 and defaulting to 20. Versions come newest first, the reverse of the beta's oldest-first order. Saved page cursors must be discarded at the switch, as a cursor from one shape is invalid on the other.